Project tags are a Claude Enterprise feature for labeling projects, chats, and sessions with the codes an organization already uses, such as a work breakdown structure (WBS) code, a charge code, or a client-matter number. Once work carries those labels, most spend can be viewed by tag in organization settings or pulled through the API, which is in beta. Anything done inside a project uses that project's tags. Work done outside a project can be tagged on the individual chat or session instead.